Priya runs a two-person startup and has been piecing together blog posts to learn how to call Claude from her own software. One post explains prompts, another explains searching documents, and none of them connect. She wants a single resource that spans the whole subject.

Claude Academy offers a course called "Building with the Claude API" that fits. It covers the full spectrum of working with Anthropic models through the Claude API: prompting, tool use, retrieval-augmented generation (RAG), agents, the Model Context Protocol (MCP), and production patterns. It runs from basic usage through advanced agent architectures.

One caveat affects her planning: the course page carries the notice "This course is retiring soon," alongside a "What replaces it" pointer. Priya should check that pointer before she commits, then decide whether to start this course now or follow its replacement.